"My password reset email never arrives" is a complete prompt for an eval case that tests a Claude API repair agent. It matches what a person would plausibly say, and it leaves the agent to retrieve the logs, run down the failing test and identify the file on its own. Keeping diagnose-or-fix prompts to the user-level complaint follows the principle that Claude Platform's eval health checklist calls "symptom, not investigation."